**I grouped by a chat tag and a project tag for a full month and got rejected. Tags don't count as dimensions, so shouldn't I have 31 days?**

Two separate limits are involved. In Claude Platform's Usage and Cost Analytics API (beta tag reporting, header `analytics-usage-cost-2026-08-24`), neither project tags nor chat and session tags count toward the limit of five `group_by` dimensions. However, grouping by `tags.claude_apps[<key>]` together with any other tag, project tags included, applies the limits for grouping with another dimension. The longest range becomes 3 days, and exceeding it returns a `400` error.

```
group_by[]=tags.claude_apps[cost_code]&group_by[]=tags.claude_project[cost_code]
```

Both kinds of tag also count toward the limit of five tags. To cover a month with this grouping, send several requests of up to 3 days each.